When should a `left_click` or `type` result describe the open tabs? In the Claude API's browser use tool (`browser_toolset_20260801`), doing so is optional outside the four tab-management members (`new_tab`, `switch_tab`, `close_tab`, `list_tabs`). It is called for when a tab opened or closed, another tab became active, a title or URL changed, or a side effect needs a `state_changes` entry. List all tabs, not just the differences. Repeats are free thanks to deduplication, and Claude avoids an extra `list_tabs` call. The report is a `browser_state` block, never sent on error results.